# Forwarding only text from a tool result to Claude

After a tool runs on an MCP (Model Context Protocol) server, the Rust client of the "Build an MCP client" tutorial (2026-07-28 docs version) needs one string to hand to Claude. Because a result may mix several kinds of blocks, the client filters them: text blocks are kept and separated by `"\n"`, while blocks of any other type are not forwarded. If a result holds two text blocks, Claude receives both, one after the other with a newline between them.

```rust
tool_result.content.iter()
    .filter_map(|block| block.as_text().map(|text| text.text.as_str()))
    .collect::<Vec<_>>()
    .join("\n")
```

The list being filtered is the result's `content` field.